**Q: Surely the dated snapshot name is universal? I was about to paste `claude-haiku-4-5-20251001` into a Converse request on Amazon Bedrock.**

Hold off, because Claude Haiku 4.5 has different IDs on different platforms. Converse and InvokeModel belong to Amazon Bedrock's `bedrock-runtime` endpoint, which takes a Bedrock-style model ID. These three strings are easy to mix up:

| Where you call Claude Haiku 4.5 | Model ID |
| :---- | :---- |
| Amazon Bedrock `bedrock-runtime` (InvokeModel, Converse) | `global.anthropic.claude-haiku-4-5-20251001-v1:0` |
| Amazon Bedrock, the other listing | `anthropic.claude-haiku-4-5` |
| Claude API | `claude-haiku-4-5-20251001` |

Your Converse request needs the first row. Copy it whole, including the `global.anthropic.` at the start and the `-v1:0` at the end. The string you were about to paste is the Claude API's ID for the model.